A shared helper in a veterinary clinic's reminder system attaches `temperature` 0.3 and `top_p` 0.9 to every model call. When the developer tries `claude-opus-5-6` with the OpenAI Python SDK, each request comes back as a 400 error.

Those sampling settings are the cause. In Claude's OpenAI SDK compatibility layer, on Claude 4.7 and later models and on Claude Mythos Preview, a `temperature` below 1 returns a 400 error, and so does any `top_p` other than `0.99`. The fix is to omit both fields:

```python
import os

from openai import OpenAI

client = OpenAI(
    api_key=os.environ.get("ANTHROPIC_API_KEY"),
    base_url="https://api.anthropic.com/v1/",
)

response = client.chat.completions.create(
    model="claude-opus-5-6",
    messages=[{"role": "user", "content": "Write a vaccine reminder for a puppy."}],
)
```

His helper breaks both rules, so removing only one of the two settings would leave the error in place.